An accountant reviewing a month-end close packet needs to tell connector data apart from exported data. For that reason the month-end-prep skill in Anthropic's Small Business plugin has Claude spell out in the packet what could and could not be read directly when the ledger is Zoho Books. The gaps are every report (P&L, cash flow, aging), journals, bank transactions or a bank feed, bills, and vendor payments. The skill's reference says that none of these is held by the Zoho Books connector.